**Q: I'm new to Claude Tag and scripting our setup. I assumed I could change any Bundle's GitHub repos through the Claude API. Is that right?**

Not for every Bundle. The call you want is Update Bundle Repositories, one of the Claude API's beta organization endpoints for Claude Tag:

```
POST /v1/organizations/claude_tag/bundles/{bundle_id}/repositories
```

It replaces the GitHub repositories that a Bundle grants Claude write access or read-only access to. The exception is that some Bundles are managed in claude.ai, and an update of one of those returns 400. Your script should be ready for a 400 response when it reaches a Bundle that is managed in claude.ai.